**Avoiding offered meeting times that are already booked**

Offering a time that later proves to be taken costs a business owner a second email exchange and an apology. To prevent this, any times Claude proposes in a scheduling reply are supposed to be real openings from the owner's live calendar. Without a connected calendar, the instruction is to ask the other person when they are available rather than make up slots. This is the scheduling pattern of the inbox-manager skill in Anthropic's Small Business plugin.